Devon leads a small product team and wants to name the teammates who can give the go-ahead for the agent to work on a request. The team runs a fork of Anthropic's Long-Horizon Coding Agent demo, the archived re:Invent 2025 project in which an autonomous agent builds applications from GitHub issues.

Approval in the demo takes the form of a rocket reaction (🚀) on the issue. The GitHub repository variable `AUTHORIZED_APPROVERS` lists who gives it: its value is a comma-separated list of GitHub usernames. Devon puts the chosen teammates' usernames into that variable, separated by commas, during GitHub repository setup.

The variable matters at the first run. The LEARNINGS.md checklist says that, after an issue is created on the target repo, the 🚀 reaction is added from an `AUTHORIZED_APPROVERS` account.